`ant beta:agents list`, the command in the Claude API's `ant` CLI that lists agents (a beta resource), translates into an HTTP `GET` on the path `/v1/agents`. The `beta:` prefix belongs to the command name and does not appear in that path. Running the command as `ant --debug beta:agents list` prints the request to stderr, and the example trace opens with these two lines:

```text
GET /v1/agents HTTP/1.1
Host: api.anthropic.com
```